`claude-sonnet-5-5` in a request's top-level `model` field makes Claude Sonnet 5.5 the executor, the model that does the work, and sets which advisors the Claude API's beta advisor tool will allow. Eleven are valid: Mythos and Fable at 5.2, 5.1 and 5, Opus 5.6, Opus 5.5, Opus 5, Sonnet 5.6 (`claude-sonnet-5-6`) and Sonnet 5.5. The advisor is the model that reads the conversation and returns guidance. Every Opus 4.x model is excluded for this executor, and such a pair yields `400 invalid_request_error`.